**Q: We do single sign-on over SAML, with LDAP behind it. Can the Claude apps gateway plug into that?**

It can't use either protocol: SAML and LDAP aren't supported. The Claude apps gateway, the self-hosted service through which developers sign in to Claude Code with corporate credentials, needs an identity provider (IdP) that speaks OpenID Connect (OIDC).

Okta, Microsoft Entra ID, Google Workspace, Keycloak and Dex all work, and so does any other OIDC-compliant IdP, such as PingFederate. What you need is the ability to create an OIDC web application for the gateway and an issuer URL that serves `/.well-known/openid-configuration`. That issuer goes into `oidc.issuer` in the gateway's `gateway.yaml` configuration file.